Colin, a technical writer, has notes from spring 2026 saying that the Model Context Protocol (MCP) group for file handling deals only with files going from users to servers. A colleague insists that the group also addresses large files coming back from tools, and Colin has to work out who is right.

The colleague has the newer information. The initial charter of the MCP File Uploads Working Group was dated 2026-04-23. On 2026-10-21, file downloads were added to its scope as a secondary item. That item concerns how a tool returns a file that is too large for a JSON-RPC message or that needs authorization to fetch. Colin should update his notes with both dates and record that upload work takes priority over the download item.